**Q: I allowlisted Anthropic's published egress IP range in our VPC Service Controls access level, yet Claude Tag's BigQuery queries are still blocked. Should I admit the source project number instead?**

Neither approach is right. The IP allowlist fails because Claude Tag's BigQuery queries reach your perimeter from inside Google Cloud rather than from that published range. The source your perimeter sees is a Google Cloud project that Anthropic owns. That project can change without notice, so don't admit it by its number. Add an ingress rule based on identity instead: admit the service account you created for Claude, allow any source (access level `*`), and target `bigquery.googleapis.com` on your project. A leaked key for that account would also pass this rule.